**Connectors for an outside counsel review in Claude Cowork**

Connectors let Claude work directly with a team's own systems. When setting up an outside counsel review in Claude Cowork, which checks an external law firm's billing and matter budgets, the user adds one connector for each tool that Claude should use. Three are suggested: iManage, NetDocuments and Microsoft 365. Permissions and access stay under the user's control.